**Where are programs in the Claude Console? And how do I tell if mine needs setup?**

Sign in to the Claude Console as an organization Admin and go to Organization settings > Programs. A program is what Anthropic issues to your organization after approving an application, for instance to the Cyber Verification Program. Each one has a program card on that page, and the card states whether the program applies automatically or needs workspaces assigned to it. Your organization must already have a grant from Anthropic for anything to appear, and roles other than organization Admin cannot view grants.